A lab technician named Yusuf automates data processing with the Python Claude Agent SDK. He wants to see each shell command that the agent requests before it runs.

A `PreToolUse` hook does this: a callback that fires on a tool call request. He wraps it in a `HookMatcher` with the `"Bash"` pattern, passes it to `ClaudeAgentOptions`, and runs the prompt through `ClaudeSDKClient` inside an async function:

```python
async def my_callback(input_data, tool_use_id, context):
    print(input_data["tool_input"])
    return {}

options = ClaudeAgentOptions(
    hooks={"PreToolUse": [HookMatcher(matcher="Bash", hooks=[my_callback])]}
)

async with ClaudeSDKClient(options=options) as client:
    await client.query("Your prompt")
    async for message in client.receive_response():
        print(message)
```

Returning an empty dictionary makes no decision, so normal permissions apply. On Claude Code v2.1.314 or later, a `"Bash"` matcher on `PreToolUse` also runs for Monitor commands, which the callback can deny but not approve.